`is below minimum supported version` is a tunnel client log message for MCP tunnels in Claude Enterprise, and the fix is an upgrade. Which upgrade depends on the tunnel. A research preview tunnel on a release before 3.0.0 follows the "Upgrading from research preview" procedure. Any other tunnel upgrades to the latest release. A research preview tunnel's page in claude.ai shows a **Beta** badge or **Beta token**, or has no **Connect tokens** section.